**Why some teammate usage has no tag**

Untagged usage from Claude Code agent team teammates is expected when those teammates run in iTerm2 panes with no tmux involved. To have that usage tagged while still giving each teammate a split pane, run the team under tmux; starting `tmux -CC` inside iTerm2 counts. The rule concerns anyone using the experimental agent teams feature in split panes who sets usage tags with the `/tags` command.